**Worked Example: Scoring Two Test Tickets for a Claude Router**

A support team wants to know whether its Claude-based ticket router is ready for production. The way to find out is to run test cases and hold the results against success criteria and thresholds fixed in advance. The team tracks accuracy and cost per classification, and could add further measures if other factors mattered.

Its Python evaluation function, `classify_support_request(ticket_contents, actual_intent)`, calls the Claude API, extracts the intent label and returns four values. The lines that score a response are these:

```python
usage = message.usage
if message.stop_reason == "refusal":
    return "", "", False, usage
# ... extract summary and intent ...
correct = actual_intent.strip() == intent.strip()
return summary, intent, correct, usage
```

A small loop drives it:

```python
cases = [
    ("Where is my package?", "Order Tracking"),
    ("I want to return these shoes.", "Refund/Exchange"),
]
results = [classify_support_request(text, label) for text, label in cases]
accuracy = sum(1 for _, _, correct, _ in results if correct) / len(results)
```

Suppose the first ticket comes back labeled `Order Tracking`. The trimmed strings are equal, so `correct` is `True`. Suppose, purely for illustration, that the second request ends with a `"refusal"` stop reason, meaning Claude declined. It is recorded as a miss and no exception interrupts the loop, so accuracy is one out of two.

For cost, each result's fourth value is the call's `usage`, which gives input and output token counts. The declined ticket's usage belongs in the total too, because certain refusals are charged. The team then compares both figures with its thresholds.